`okta-pipeline` is an example federation rule for Claude API Workload Identity Federation with Okta. Its `subject_prefix` matches the token's `sub` claim, which is the service app's Client ID. The rule references a federation issuer through `issuer_id`, targets a service account, and sets a workspace, the OAuth scope `workspace:developer` and a token lifetime of 600 seconds.

```json
{
  "name": "okta-pipeline",
  "issuer_id": "fdis_...",
  "match": {
    "subject_prefix": "0oa1b2c3d4e5f6g7h8i9",
    "audience": "https://api.anthropic.com"
  },
  "target": { "type": "service_account", "service_account_id": "svac_..." },
  "workspace_id": "wrkspc_...",
  "oauth_scope": "workspace:developer",
  "token_lifetime_seconds": 600
}
```